**Credentials and binaries: two setup problems in Zoom Video SDK apps for iOS**

The Zoom plugin is a partner-built Claude plugin for planning, building and debugging Zoom integrations, kept at `partner-built/zoom-plugin` in Anthropic's knowledge-work-plugins GitHub repository. Its Video SDK skill includes a troubleshooting guide titled "iOS Common Issues", which takes up four problem areas: joins that fail with a token or auth error, media controls that appear stuck, a participant list or video tiles that desync, and build or runtime binary issues. The first and last of these areas send the developer to the app's setup, but to different parts of it.

**Join fails with a token or auth error.** Here the guide directs attention to credentials. Three properties are to be validated: the token's issuer, the token's expiry, and its pairing with the Video SDK key. A further check spans two systems, since the backend and the iOS app have to use the same environment and project credentials.

**Build or runtime binary issues.** Here the guide directs attention to how the app is packaged. The developer confirms the setup for embedding the framework and for signing it. The developer then reconciles the architecture slices, meaning the builds for particular processor architectures inside a binary, with the deployment target requirements, where the deployment target is the minimum operating system version that the app supports.

The two lists do not overlap. An auth error at join time calls for comparing the token, the key and the credentials on the backend and in the app. A binary problem, whether it appears during the build or at runtime, calls for reviewing embedding, signing, slices and the deployment target.